An admin table at a car-sharing company lists transcripts of Claude sessions that ran in the cloud, and the designer has asked for an "Expires on" column. The developer cannot compute one from a standard number of days, because neither kind of cloud transcript in the Compliance API has a default retention period.

A column showing who controls deletion is more accurate:

- **Claude Tag session transcripts** are controlled by the organization. They are deleted together with their channel or Slack workspace.
- **Other remote session transcripts** are controlled by the organization's users by default. For sessions that Claude starts from a chat, the organization's retention policy applies as well.

Having no default period does not make a transcript permanent. The Compliance API cannot return one after it is deleted, so any transcript the company must keep should be exported to its own archive on ingestion.